**Q: We use Claude Code through the API Console, no Team plan. Where are the analytics, and who gets them?**

Log in to your Claude Console account at platform.claude.com, then open the **Claude Code** page, which is at platform.claude.com/claude-code. That page is where API Console users reach Claude Code usage analytics, the feature for monitoring how an organization uses Claude Code. Three Console roles have access: Admin, Billing and Developer. Someone who holds the Developer role can therefore view the analytics without being an Admin. One limit applies to Console users: contribution metrics, the public beta that connects to GitHub to compare code shipped with and without Claude Code, aren't available to them.